Using a customer's own bucket and key is the Enterprise Frontier Safeguards (EFS) option for a platform, a business serving customers with Claude, in either of two cases. One is a customer who needs safety data kept in their own cloud account. The other is a customer who needs to be able to revoke their key. The bucket lives in Amazon S3 or Google Cloud Storage. This option exposes some of the platform's text to the customer, so a platform that must keep its prompts from that customer holds the bucket itself.